Nine situations can end a Claude Messages API response: natural completion (`end_turn`), the request's token limit (`max_tokens`), a custom stop string (`stop_sequence`), a tool call (`tool_use`), a server-tool loop's iteration limit (`pause_turn`), a declined request (`refusal`), a full context window (`model_context_window_exceeded`), a server timeout under Resumable Messages (`server_timeout`, beta), and a schema mismatch (`schema_enforcement_failed`). Whichever one applies is reported in the top-level field `stop_reason`, for example `"stop_reason": "end_turn"`. Its neighbors in the response object are `stop_sequence` and `stop_details`.